**Q: Does Claude log anything when people work on the knowledge docs in a Claude Security scan project? I'd like to see that history from a script.**

Yes. The Claude Compliance API's activity feed, `GET /v1/compliance/activities`, records four activity types for knowledge documents in Claude Security scan projects:

- `claude_security_knowledge_document_created`: a document was created.
- `claude_security_knowledge_document_updated`: a document, such as the project's threat model, was changed.
- `claude_security_knowledge_document_deleted`: a document was deleted.
- `claude_security_knowledge_document_version_restored`: an earlier version was written back as the newest one.

Filter by type with `activity_types[]`, which cannot be combined with `exclude_activity_types[]`:

```
GET /v1/compliance/activities?activity_types[]=claude_security_knowledge_document_updated
```

Results are paginated, and a page can hold fewer than `limit` activities while `has_more` is `true`. Keep paging until `has_more` is `false`.